**What US-only inference doesn't cover in Claude**

Turning on the US-only inference setting on a Claude Enterprise plan governs where Claude's inference runs and has no effect on where a third-party service operates. An outside service linked to Claude handles data on infrastructure of its own, follows its own terms, and may be located outside the United States. Transfers are encrypted, and syncing is limited to content the person is already allowed to view in that service. These points apply to Claude's connectors, the feature that links Claude to such services.